**Why host-supplied policy settings can be ignored**

A host application built on the TypeScript Agent SDK can pass policy-tier settings to a spawned Claude Code session, yet they may not apply where an admin has deployed managed settings. Merging on such a machine requires `parentSettingsBehavior: 'merge'` in the admin's highest-priority managed source; otherwise Claude Code disregards what the host sent. A `policyHelper` that supplies managed settings blocks the merge in every case. Even a permitted merge is screened by a restrictive-only filter. The `query()` option carrying these host settings is `managedSettings`.